Wen's app copies files out of an agent session, and a few of them don't match the originals once saved. She wants to detect the problem at read time instead of hearing about it from users.

The TypeScript Agent SDK flags this case in the response of `readFile()`. The `SDKControlReadFileResponse` has an optional `lossy` boolean. When `lossy` is `true`, the bytes that were read weren't all valid UTF-8.

The fix is to read the same file again with `encoding: 'base64'`. The second response then holds base64 data in `contents`, and its `encoding` field is set to `'base64'`.

The `lossy` field requires Claude Code v2.1.317 or later. Because the SDK version tracks the bundled Claude Code version, Wen needs the SDK release with the same patch number or later.